**Q: Beginner here. My agent needs to reach Slack through MCP as a particular person. Where do I save that person's OAuth token?**

Save it as a credential inside a vault, the Claude Managed Agents store for MCP server auth. With the Go SDK, call the beta method `client.Beta.Vaults.Credentials.New` with the vault's ID, a label, and an `Auth` union set to its `OfMCPOAuth` variant:

```go
credential, err := client.Beta.Vaults.Credentials.New(ctx, vault.ID, anthropic.BetaVaultCredentialNewParams{
    DisplayName: anthropic.String("Alice's Slack"),
    Auth: anthropic.BetaVaultCredentialNewParamsAuthUnion{
        OfMCPOAuth: &oauth,
    },
})
```

The variable `oauth` is an `anthropic.BetaManagedAgentsMCPOAuthCreateParams` that you fill in. Its `MCPServerURL` is `"https://mcp.slack.com/mcp"` for Slack, and it also carries `AccessToken`, `ExpiresAt` and `Refresh`. `OfMCPOAuth` takes a pointer, hence the `&`. Sessions then attach the vault through `VaultIDs`.